Every Monday, a marketing coordinator at a skincare brand waits for an analyst to write a database query or export a spreadsheet before she can answer a simple question about customer purchases. She doesn't know SQL, the query language that analysts use, and the delay slows her planning.

Subtotal: For Brands is aimed at this situation. Subtotal connects brands to verified purchase history that consumers choose to share from retailer accounts such as Amazon, Walmart and Target, and the plugin brings that data into Claude. Marketing, insights and operations teams can then ask questions in plain English instead of writing SQL or exporting reports. She could type a question such as "What were our monthly trends at Target?" once she has signed in with her Subtotal dashboard credentials and chosen her team. A Subtotal account with an active plan is required.